**I'm pretty new to Claude's Message Batches API. I noticed a mistake halfway through a big batch and canceled it. Is everything it had already finished thrown away?**

Not necessarily. A canceled Message Batch might still hold partial results, covering the requests that were processed before the cancellation. Wait until the batch's `processing_status` is `ended`, then read the results and match each one to its request by `custom_id`, the identifier you gave it. Requests that the cancellation stopped before they reached the model have the result type `canceled`, and you aren't billed for those. In Python:

```python
import anthropic

client = anthropic.Anthropic()

for result in client.messages.batches.results("msgbatch_01HkcTjaV5uDC8jWR4ZsDV8d"):
    if result.result.type == "succeeded":
        print(f"Finished before cancel: {result.custom_id}")
```